Priscilla builds internal tools on a Windows workstation. A colleague on another operating system tells her to open `~/.claude/settings.json` to change her Claude Code defaults, and she has no idea which folder the tilde points to on her PC.

In Claude Code's paths, `~/.claude` is the `.claude` folder in your home directory. On Windows, it means `%USERPROFILE%\.claude`. Her user settings file, which holds personal preferences such as theme, editor mode and default model, therefore sits here:

```
%USERPROFILE%\.claude\settings.json
```

The file may not be there yet, since installing Claude Code doesn't create any settings file. Priscilla can create it herself, or Claude Code writes it when she saves a user setting such as the theme. A bare `.claude` with no tilde is a different folder, the one inside a project.